Luis is building a reading-list feature for a public library's research helper. Each time Claude looks something up online for a patron, he wants to show the names and links of the pages it found. His first attempt scans Claude's prose for anything that resembles a link.

The Claude API gives him structured data for this. In a response where Claude used its built-in web search tool, two similarly named blocks matter. The `WebSearchToolResultBlock` contains the search results, and each `WebSearchResultBlock` is an individual search result with a title and a URL. A single search returns multiple results, so Luis goes through each `WebSearchResultBlock` and takes its title and URL for his list. The library's organization must enable the Web Search tool at https://platform.claude.com/settings/capabilities before the tool can be used.